**Inference works through the gateway, but fast mode doesn't**

Behind an LLM gateway, Claude Code can answer prompts normally while failing to offer fast mode, the lower-latency option billed at a higher per-token rate. This happens when the network forbids direct egress to `api.anthropic.com`. One request ignores `ANTHROPIC_BASE_URL` and goes straight to that host, so the block stops it while gateway-routed inference gets through. That request is the fast mode availability check, which Claude Code makes for the organization before offering the feature on the Anthropic API.